**Must I merge my projects into a monorepo before a Claude Managed Agents session can see all of them? We write in C#, if that matters.**

You can leave the repositories separate. A Claude Managed Agents session (beta) can mount more than one GitHub repository in its sandbox. When you create the session, you pass an array of resources, and each extra entry whose type is `github_repository` mounts another repository.

Your language matters only for spelling. The array is called `Resources` in C# and Go, while it appears as `resources` in Python. Three projects means three `github_repository` entries in that one array. Settle the list before creating the session, because changing which repositories are mounted later requires a new session.